**Q: Can any Claude Console user start on self-hosted Claude Managed Agents, or is it gated? Someone elsewhere in my company seems to be using it already.**

It's gated: access has to be granted. The way to request it is to contact your Anthropic account team.

Since a colleague is already using it, first check whether one of your Claude Console organizations has access. An organization can already hold it. If you belong to such an organization, sign in to the Claude Console at https://platform.claude.com and switch to that organization. If none of the organizations you belong to has access, take the request to your Anthropic account team.